# Briefing: The Knowledge Graph Guide in Anthropic's claude-cookbooks

**Subject.** The guide "Knowledge Graph Construction with Claude" lives in `capabilities/knowledge_graph` in the claude-cookbooks repository. A knowledge graph is a set of entities joined by relations, and the guide shows how to build one from unstructured text using Claude.

**Tasks taught.** There are four: named entity recognition, relation extraction, entity resolution and entity summarization.

**Contents.**

- `guide.ipynb` is the main tutorial notebook.
- `data/` holds gold-standard triples for evaluation.
- `evaluation/` holds the precision/recall scoring scripts.

**Running the scorer.** Setup takes place at the repository root. The first command installs dependencies, the second creates the `.env` file where `ANTHROPIC_API_KEY` must be added, and the third starts the evaluation.

```bash
uv sync --all-extras
cp .env.example .env  # then edit .env to add ANTHROPIC_API_KEY
uv run python capabilities/knowledge_graph/evaluation/eval_extraction.py
```

**Entity results on record.** Precision describes how many extracted entities are correct, recall describes how many hand-labeled entities were found, and F1 summarizes both. Using `claude-haiku-4-5` with the guide's extraction prompt, the evaluation recorded entity precision of 0.80–0.90, recall of 0.70–0.85 and F1 of 0.75–0.85.

**Caveats.** The evaluation README calls those ranges indicative, as actual scores differ from one run to the next because of model non-determinism. The figures also belong to `claude-haiku-4-5` only. The script's default is now `claude-haiku-5-5`, and a new run is needed to refresh the baseline.